Two agents in a sheet-music service work on the same score: one transcribes audio to notation and the other adds fingering marks. Their developer sees that the second agent can open the notation file that the first one saved, yet it knows nothing of the conversation in which the first agent chose a tempo.

That is how a multiagent session in Claude Managed Agents (beta) divides things. What is isolated is context. Each agent runs in its own session thread, an event stream with a separate conversation history. The sandbox, the filesystem and the vault credentials are shared by all agents in the session.

So the notation file needs no copying, and both agents work with the same vault credentials. The tempo decision lives in only one agent's history. The developer can have the transcriber save such decisions to a file that the fingering agent reads.